# Claude-issued or identity provider-issued: what varies, and what to tell administrators

With Enterprise Managed Auth on Claude Team and Enterprise plans, the identity assertion (the signed JWT that Claude swaps for your connector's access token) comes from Claude or from the customer's identity provider. A typical Claude-issued payload has `iss`, `sub`, `email`, `aud`, `client_id`, `resource`, `scope`, `aud_tenant`, `iat`, `exp` and `jti`, with `iss` shaped like `https://identity.anthropic.com/issuers/<issuer-id>` and `aud` holding your authorization server's issuer.

| Situation | How to handle it |
| - | - |
| No `scope` or `aud_tenant` | Possible from either issuer kind |
| No `email` or `resource` | An identity provider may omit them |
| A different lifetime | An identity provider may set its own |
| `resource` is an array | An identity provider may send one |
| No `auth_time`, `amr` or `acr` | Optional in Claude-issued assertions |

When Claude does include `auth_time`, it marks the moment the identity provider authenticated the user, or failing that, the moment of sign-in to Claude. Claude forwards `amr` and `acr` from the identity provider as received. Don't conclude from an absent `amr` that multi-factor authentication was skipped.

Two claims depend on the customer's identity provider configuration, so your setup documentation should state both values:

* **The client ID.** The identity provider sets `client_id`, which must match the ID Claude presents to your authorization server.
* **Your `resource`.** The identity provider may send a value that an administrator entered.

Two changes on your side call for advance notice to administrators. One is adding or removing `private_key_jwt`, which can change the client ID and halt identity provider-issued sign-ins until they update it. The other is starting to check the `resource` claim.